# Briefing: why the privacy-legal configuration file is built carefully

**Subject.** The privacy-legal plugin in the GitHub repository anthropics/claude-for-legal depends on a plain-text file, CLAUDE.md, that its cold-start-interview skill writes and that the plugin reads every time.

**What the plugin keeps.** According to the skill's orientation text, privacy-legal maintains three things. The first is a practice profile covering the data processing agreement (DPA) playbook, the house style for privacy impact assessments (PIAs) and the regulatory footprint. The second is a processing-activity register, and the third is a set of per-activity PIAs and DPA reviews. Any interview answer can be changed afterward.

**The cost of vague input.** The skill reasons that, because every command reads this configuration, generic answers lead to generic output. The results it names are a default DPA position, a default PIA format, a default workflow for data subject access requests (DSARs), and a review that draws no distinction between a B2B processor agreement and a consumer-controller one.

**How information is collected.** Claude is instructed to presume that material such as a company description, playbook, escalation matrix, style guide, handbook, jurisdiction list or matter portfolio is probably already written down. It should request a link or a paste before asking anyone to type from memory. For anything longer than a sentence, the default ask is "Paste a link or a doc, or give me the short version."

**The cost of wrong input.** A wrong fact written into CLAUDE.md propagates into every future output, the skill warns. When a user states a rule citation, statute number, case name, deadline, threshold, jurisdiction or registration number that Claude can sanity-check, the check is to come before the fact is recorded. A conflict with Claude's understanding or with pasted material is raised with `[premise flagged — verify]`, and the user is asked to confirm which version goes in the profile.